**AWS Transform: What the Plugin Migrates and How It Works**

AWS Transform is a plugin in the Claude plugin marketplace, listed at claude.com/marketplace/plugins/aws-transform. Its job is to migrate, modernize, and upgrade codebases to AWS, and it does this through guided workflows that proceed in several phases.

Four platform migrations fall within its scope. A platform migration moves a workload from an existing framework, language, virtualization platform, or database to a new target. Applications on .NET Framework move to .NET 8/10. Mainframe programs written in COBOL are transformed into Java. VMware virtual machines are moved to EC2, and SQL Server databases are converted to Aurora.

A second category of work keeps the language the same and raises its version. The plugin performs these upgrades for Java, Python, and Node.js, and it also upgrades AWS SDK versions. Java therefore appears twice in the plugin's scope: it is the target of the COBOL migration, and it is one of the three languages whose version can be upgraded.

To carry out this work, the plugin connects to the AWS Transform MCP server. Three activities run through that connection: running assessments, generating migration plans, and executing transformations. The listing states that all of them come with human-in-the-loop checkpoints, meaning points at which a person takes part in the process, and that these checkpoints occur at every stage.